A developer who has 1 to 1.5 hr, too little for the 8 to 9 hr courses in Claude Academy's "Build with the API" group, has two shorter options there, each with a single quiz and a completion badge. The 1 hr course of 4 lessons is "Introduction to evals". The 1.5 hr course of 9 lessons is "Tool use with the Messages API".